A sysadmin at a regional newspaper writes a small script that posts "worked" or "failed" to the team chat whenever someone sets up automatic connector access. A colleague points out that two labels may not be enough.

The colleague is right. In Claude's Compliance API (`GET /v1/compliance/activities`), the `mcp_server_managed_auth_issuer_registered` activity records an administrator asking an MCP server's authorization server to trust an identity issuer for enterprise managed authorization (auto-connect). Its `outcome` has three real values. "success" means the authorization server accepted the issuer, and "refused" means it answered with a refusal. "unconfirmed" means no clear answer came back, so the issuer may or may not be trusted.

For that third case, the script should prompt someone to ask the connected service behind the MCP server, which is the way to find out. The listed value "unspecified" is never emitted.